Can a Haiku model power an agent on Anthropic's managed infrastructure? Yes, if it is `claude-haiku-5-5` or `claude-haiku-4-5-20251001`. The Mythos family qualifies through `claude-mythos-preview`, `claude-mythos-5`, `claude-mythos-5-1` and `claude-mythos-5-2`, and the Fable family through `claude-fable-5`, `claude-fable-5-1` and `claude-fable-5-2`. Each of these nine IDs appears, next to a group of Opus and Sonnet models, among the supported models for Claude Managed Agents (beta).